Tomás runs the stockroom of a bicycle parts wholesaler. Small items go by post, heavier boxes go with a courier, and overseas orders use yet another company. He keeps several browser tabs open all day and would like one place where a shipment can be started and finished.

The Claude marketplace listing for the Shippo plugin addresses this. According to the listing, Shippo connects users to USPS, UPS, FedEx, DHL, and 40+ carriers, a carrier being a company that transports and delivers packages. The stated purpose of those connections is that a shipment can be handled end to end right inside Claude. For Tomás, that means comparing live rates, buying and printing a label, validating the address and tracking the package in a single conversation. The listing names those four carriers individually and gives the rest only as the figure "40+ carriers".